**What `sandbox.filesystem.disabled: true` stops enforcing**

`sandbox.filesystem.disabled` turns off filesystem isolation in the Claude Code sandbox when it is `true`. Claude Code then doesn't enforce these limits:

* `denyRead`, `denyWrite`, and `ask` entries, which block paths or hold them for your approval
* deny entries in `credentials.files`, including `mask` entries that fell back to denying
* the list of locations hidden by default

Two protections keep working: `credentials.envVars` entries and applied `mask` entries. Some filesystem limits also still apply while `CLAUDE_CODE_SUBPROCESS_ENV_SCRUB` is set to `1`.